A junior accountant is told to pull what the company held on a date some weeks back. A colleague gave him a report name, yet he cannot find it as a separate report in the TRES Finance interface. The report he needs is Historical Balance Format (API type `HISTORICAL_BALANCE`), and it is not a standalone UI report.

According to the TRES Finance Report Catalog, it is generated when the Asset Balances report is exported with Time Capsule enabled. Time Capsule is the option that reconstructs balances at a past date. The accountant therefore exports Asset Balances with Time Capsule turned on for the date he wants. The result has the same key columns as Asset Balances, but it shows reconstructed balances at the selected past date instead of current ones.